After two eval runs, a developer of a product-description generator for online shops has good news: a strong Claude model passed at low effort, and the tier beneath it passed too. She is ready to ship the second one and call the cost work finished.

The model × effort cost walk, an eval-driven search over model tiers and effort levels on the Claude API, has one more question. A pass makes that cell (one tier at one effort) the incumbent, the cheapest passing option so far, and the walk steps down another tier, entering only cells projected to cost less than the incumbent. It ends only once no unprobed cell projects under that cost.

In a measured ordinary-workload migration, the actual program never tried the next tier further down. Replaying the walk on that migration asks exactly that question, and she should too.